The `match` argument of an `anthropic_federation_rule` (Anthropic Terraform provider, Claude API) decides which GitHub Actions runs may exchange their OIDC token for a short-lived access token. This rule accepts runs started by a push to main. It checks claims and not the token's subject, since GitHub Actions writes the subject in more than one format.

```hcl
resource "anthropic_federation_rule" "deploy" {
  name      = "research-deploy"
  issuer_id = anthropic_federation_issuer.github.id
  match = {
    claims = {
      repository_id       = var.github_repository_id
      repository_owner_id = var.github_repository_owner_id
      ref                 = "refs/heads/main"
      event_name          = "push"
    }
  }
  oauth_scope = "workspace:developer"
  target = {
    service_account = { service_account_id = anthropic_service_account.ci.id }
  }
  workspace_id = anthropic_workspace.research.id
}
```